**The `client.messages.create` call in definitions-based moderation**

`client.messages.create` is the Python SDK method that sends the moderation request to the Claude API in Anthropic's definitions-based content moderation example. The call selects `claude-haiku-4-5-20251001`, a Haiku model chosen for lower costs, and sets `max_tokens` to 200. A single user message carries `assessment_prompt`, the string containing the content to check, the unsafe categories with their definitions, and the JSON reply format. Here `client` is the SDK client object.

```python
response = client.messages.create(
    model="claude-haiku-4-5-20251001",
    max_tokens=200,
    messages=[{"role": "user", "content": assessment_prompt}],
)
```